**`moderate_message_with_definitions` (Python, Claude API)**

`moderate_message_with_definitions` is Anthropic's example function for content moderation with Claude that pairs each unsafe category with a detailed definition. It extends a simpler function, `moderate_message`, which takes `unsafe_categories`, a collection of names only. The extended version accepts `unsafe_category_definitions`, a mapping from category to definition, and formats it one entry per line so that the prompt carries both names and definitions.

```python
def moderate_message_with_definitions(message, unsafe_category_definitions):
    unsafe_category_str = "\n".join(
        f"{category}: {definition}"
        for category, definition in unsafe_category_definitions.items()
    )
```

The resulting string goes into the assessment prompt.